**Decision guide: choices to make before flattening ASM JSON**

ASM is a JSON format for instrument data that the instrument-data-to-allotrope skill, part of Anthropic's Bio-Research plugin, can flatten into CSV. The skill's flattening guide leaves a few decisions to the user.

*Is a flat table needed?* The guide calls ASM semantically rich but hierarchical, and flattening serves destinations that want rows and columns. It lists import into a LIMS (laboratory information management system) such as Benchling, STARLIMS or LabWare, analysis in Excel or CSV, loading into a database, and quick visual inspection.

*Does the data contain data cubes?* Ordinary data follows the rule of one row per measurement, with metadata repeated. Data cubes, meaning time series and spectra, need special handling, and there are three options.

To give each point its own row, expand the cube:

```csv
sample_id,time_seconds,absorbance
Sample_A,0,0.100
Sample_A,60,0.125
Sample_A,120,0.150
```

To place the measurements in columns, use wide format:

```csv
sample_id,abs_0s,abs_60s,abs_120s
Sample_A,0.100,0.125,0.150
```

To keep the series together, store a JSON array in one cell. Only some systems support this form.

```csv
sample_id,absorbance_timeseries
Sample_A,"[0.100,0.125,0.150]"
```

*Must the schema version be tracked?* Flattening deliberately leaves out top-level metadata so that the table concentrates on experimental data. The omitted items include `$asm.manifest` (model version and schema URIs) and any root-level field outside the technique aggregate document, the technique's container such as `plate-reader-aggregate-document`. Where compliance or audit purposes call for schema version tracking, the guide suggests keeping the original ASM JSON next to the CSV, or changing the flattening script to include those fields.